**Telling model calls from code calls**

An agent built on the Claude API can receive a tool request from two places: the model itself, or code that Claude wrote and is running in the code execution environment. The second path is programmatic tool calling (PTC), a beta feature turned on with `advanced-tool-use-2025-11-20`. To find out which path produced a request, the November 24, 2025 Claude Cookbook tutorial, written with the Anthropic Python SDK, looks for one of two values. `"direct"` means the model asked, and `"code_execution_20250825"` means the running code asked. Both values are found under the `type` key of the `tool_use` block's `caller` field.

```python
called_from_code = block.caller["type"] == "code_execution_20250825"
called_by_model = block.caller["type"] == "direct"
```